Not every Claude API endpoint necessarily has a dedicated method in the beta Anthropic Rust SDK. When one is lacking, you can keep using the same client and address the endpoint by path. Build the payload as JSON, name the path, hand over the payload and await the call:

```rust
let body = json!({ "name": "my-widget" });
let widget: Value = client.post("/v1/widgets").json_body(&body).await?;
```

The pieces at work are the client's HTTP methods (`get()`, `post()` and the others), plus `json_body()` for requests that carry JSON.